**Troubleshooting: Claude requests that fail on Amazon Bedrock**

*A request with top-level `cache_control` returns a 400.* Automatic prompt caching is GA on Bedrock in general, but the `bedrock-runtime` endpoint refuses the top-level field. Remove it and place explicit cache breakpoints in the request.

*A request with `eager_input_streaming` returns a 400.* This field turns up with fine-grained tool streaming, which is GA on Bedrock and documented for all models. Check which deployment is being called: older ones, namely Opus 4.5/4.6, Sonnet 4.0/4.5 and Haiku 4.5, have rejected it.

*Tool search does not work through Converse.* The tool search server tool is GA on Bedrock, as it is on the Claude API, Claude Platform on AWS, Vertex AI and Microsoft Foundry. On `bedrock-runtime`, however, only the InvokeModel API carries it, so move the call there.

*A computer use tool is rejected.* The accepted version depends on the model. Claude Opus 5.6 and Claude Sonnet 5.6 refuse the earlier computer use tools on Bedrock too, so switch to `computer_toolset_20260801`, which is GA and needs no beta header. The older `computer_20251124` and its predecessors are beta on every platform.

*Web search or web fetch is unavailable.* Neither server-side tool is supported on Bedrock, so no change of tool version helps. Web search is GA on the Claude API, Claude Platform on AWS, Vertex AI and Foundry, while web fetch is GA on the Claude API, Claude Platform on AWS and Foundry. Use the first-party Claude API or a different approach.